People add plugins from Anthropic's directory while using claude.ai or Cowork, so the author of a Claude Code plugin needs to know which of its components will load in those two products. Finding that out is one of the steps to take ahead of submitting in the developer portal at claude.ai/directory/manage. The place to look is the component support table, published on claude.com.